**I'm porting an older script that sets temperature and starts Claude's reply for it. Surely those basics still work on Claude Sonnet 5.6?**

Neither should be carried over. On the Messages API, a request to Claude Sonnet 5.6 needs to leave out all three sampling parameters: `temperature`, `top_p`, and `top_k`. Starting the reply yourself is called prefill, meaning that `messages` (`Messages` in the C# and Go SDKs) ends with an assistant turn that you wrote. That has to go as well. Including a sampling parameter or a prefilled turn can get you a 400 error. This Python request has neither:

```python
client = anthropic.Anthropic()

client.messages.create(
    model="claude-sonnet-5-6",
    max_tokens=4096,
    messages=[{"role": "user", "content": "..."}],
    output_config={"effort": "medium"},
)
```